**I want a small Python helper that calls Claude on behalf of a given user and labels only that call in my traces. How would you write it?**

Attach a `user.id` baggage entry (an OpenTelemetry key-value pair sent in the `baggage` header) to the current context, make the Anthropic SDK call, and detach in `finally`:

```python
from anthropic import Anthropic
from opentelemetry import baggage, context

client = Anthropic()

def ask(user_id, text):
    token = context.attach(baggage.set_baggage("user.id", user_id))
    try:
        return client.messages.create(
            model="claude-opus-5-6",
            max_tokens=1024,
            messages=[{"role": "user", "content": text}],
        )
    finally:
        context.detach(token)

message = ask("4f2a", "Hello, Claude")
```

The W3C baggage propagator must be registered. Pass opaque IDs, since the Claude API drops one that contains an email address. Organizations with a HIPAA or FERPA data-handling restriction with Anthropic get no `user.id` on their API spans.